**Design note: client-side compaction for Claude Fable 5.1**

Compaction replaces a long conversation with a summary so that work can continue in a new context window. Claude Fable 5.1 responds well to an explicit statement of what the summary has to retain. Server-side compaction already does this. An application that compacts in its own code has to send the instruction itself.

Anthropic's client-side instruction asks for the summary inside `<summary></summary>` tags and sets a goal: the new context window should carry on without redoing work or needing constraints and context supplied again. Six kinds of content must survive:

1. Difficulties or problems that arose, with how each was handled or resolved.
2. Possibilities, options, or approaches that were raised, tried, or set aside, along with the reasons.
3. Whatever was asked for, decided, agreed, ruled out, or established as a preference, constraint, or boundary, stated exactly.
4. The present state: what has been covered, settled, or completed.
5. Anything still open, unresolved, promised, or expected next.
6. Details that would be hard to reconstruct, kept exactly: names, numbers, dates, exact wording, links, and references.

Length is handled by one rule, quoted here:

```text
Be complete on these even at the cost of length; keep everything else concise.
```

The instruction also treats the two speakers unequally. What the user said, asked for, shared, or established stays close to the user's own words. The model's explanations and reasoning can shrink much further, down to what they concluded or produced, provided none of the six items is lost. Consider a session in which the user ruled out a library and the model spent several turns comparing alternatives. The user's ruling is kept in exact terms, while the comparison reduces to the options considered and why each was chosen or dropped.